**Screenshot file is double my Mac's reported screen size. Bug in my capture code?**

*I'm wiring up Claude's computer use tool and the PNG has twice the width and height that macOS lists.*

That's normal for a macOS Retina display, which captures at a device pixel ratio of 2. The image has twice the resolution of the logical coordinates used for positioning on screen. Claude answers in the pixel space of the screenshot it received, so an uncorrected coordinate points to the wrong place.

Choose one of two fixes. You can downscale the screenshot by 2x before sending it, which makes Claude's coordinates match the logical ones. Alternatively, send the full capture (provided it fits the model's image limits) and halve what comes back, so (1200, 700) becomes a click at (600, 350).